**Warning users before they run out of tokens in Claude Desktop on 3P**

Once both `inferenceMaxTokensPerWindow` and `inferenceTokenWindowHours` define a token limit, users see a warning at 75 percent of it by default. An administrator can move that threshold anywhere from 1 to 100, and choosing 100 leaves just the warning at the limit. The notice can come too late: the app tallies usage when Claude completes each reply, so one lengthy request may hit the cap first. The threshold is set with `inferenceTokenWarningPercent`, introduced in version 4.29.0 under the label "Token limit warning".